**Working back from a successful token login**

The sign of a working setup is a log entry showing the caller's subject (`sub=`), the label of the issuer (its `name`), and `auth=oidc`. A self-hosted Claude Managed Agents server writes these when a request carrying `Authorization: Bearer <token>` is authenticated, on any route where the server API key is accepted. Three things have to happen beforehand. The identity provider knows the server as an API, for example `api://cma-server`, and clients request tokens for it. The settings file lists the provider in `auth.issuers`. The servers have been restarted. Together these steps turn on single sign-on.